**On-call runbook: Claude Platform on AWS requests stopped by spend**

Claude Platform on AWS is the Anthropic-operated Claude API that you reach through your AWS account. Use this runbook when spend has stopped its requests.

**Step 1: read the status code.**

| Status | Cause | Ends when |
| --- | --- | --- |
| HTTP 429 (spend-cap error) | Usage this calendar month reached the cap of your Start, Build, or Scale usage tier | 00:00 UTC on the first of next month, or a move to a higher tier |
| HTTP 400 (spend limit error) | Usage reached a monthly limit that an Admin set below the cap for the organization or one workspace | The same date, or the limit is raised or removed |

**Step 2: see who was emailed.** A tier cap notice goes to the organization's **Email recipients** and to the address used at AWS Marketplace sign-up. An organization limit notice goes to **Email recipients** alone. Admins are not notified as a group, since this platform offers no role-based recipients.

**Step 3a: for the 400.** Have an Admin raise or remove the limit at `platform.claude.com/spending/spend-limits` in the Claude Console. Limits are in US dollars at list prices.

**Step 3b: for the 429.** Stop retrying, because retries keep failing, and request a higher tier. Skip the AWS quota systems: Anthropic manages rate limits itself. An Admin clicks **Request higher limits** at `platform.claude.com/spending/rate-limits`. That form is closed to organizations with HIPAA readiness, Zero Data Retention (ZDR), or customer-managed encryption keys (CMEK). Every organization may contact its Anthropic account representative or Anthropic support.

**Step 4: warn finance.** Spend can lag recent usage by about 2 hours, so usage may have passed the cap or limit before failures began. That excess is billed.